# Walkthrough in Three Stages: One ShoppingAgent, Three Platforms

This sequence follows the `client` argument of the Messages API agents in anthropics/commerce-agents from the default setup to Vertex AI and then to Foundry.

**Stage 1: no client.** `ShoppingAgent` and `MerchantAgent` build their own `AsyncAnthropic` when none is passed. That client picks up three environment variables: `ANTHROPIC_API_KEY`, `ANTHROPIC_AUTH_TOKEN` and `ANTHROPIC_BASE_URL`. Exporting `ANTHROPIC_AUTH_TOKEN` and `ANTHROPIC_BASE_URL` sends the example APIs to a gateway.

**Stage 2: GCP Vertex AI.** Run `pip install "anthropic[vertex]"` and rely on Application Default Credentials. The memory model id takes the Vertex form, with `@` before the date.

```python
common = dict(backend=your_backend, skills_dir=Path("shopping-agent/skills"))

agent = ShoppingAgent(
    **common,
    config=ShoppingAgentConfig(memory_model="claude-haiku-4-5@20251001"),
    client=AsyncAnthropicVertex(project_id="your-project", region="global"),
)
```

**Stage 3: Microsoft Foundry.** The client names a resource and authenticates with an Azure API key; `azure_ad_token_provider=` is the alternative for Entra ID. The memory model id carries no date.

```python
agent = ShoppingAgent(
    **common,
    config=ShoppingAgentConfig(memory_model="claude-haiku-4-5"),
    client=AsyncAnthropicFoundry(resource="your-resource", api_key="your-azure-key"),
)
```

**What holds in stages 2 and 3.** The supplied client handles every call the agent makes. That includes the turn loop, which uses `messages.stream`, or `beta.messages.stream` when server-side clearing of old tool results is on. It also includes memory extraction and the analysis delegate's `messages.create`. The deployment guide says any async client in the `anthropic` package fits the argument. The annotation on the parameter is `AsyncAnthropic`, however, so a type checker needs a `cast` for `AsyncAnthropicVertex`, `AsyncAnthropicFoundry` and the other platform classes.